**Q: I pass Claude Code a `--system-prompt` with a long fixed part and a short part that varies. I thought only the SDK's array form got global caching. Still true?**

That changed in Claude Code 2.1.275 (September 17, 2026). The release improved prompt caching for a `--system-prompt` that contains a `__SYSTEM_PROMPT_DYNAMIC_BOUNDARY__` line. Text above that line became cached globally, matching what the SDK's array form already did.

To use it, put the fixed text first, then the marker line, then the part that varies:

```
Fixed instructions go here.
__SYSTEM_PROMPT_DYNAMIC_BOUNDARY__
Text that varies goes here.
```

The improvement applies to prompts that include the boundary line, and it is the text above the line that gets the global caching.